**Keeping docs or an issue tracker beside your running app in Claude Desktop**

You can read a library's documentation or a ticket next to your running app in the Code tab of Claude Desktop. On Windows the shortcut is **Ctrl+Shift+B**, on macOS it is **Cmd+Shift+B**, and selecting **Browser** works too. What appears is a browser with tabs that can load any site. If the tracker requires a login, sign in there, even when the site uses a popup flow like Google OAuth. This tabbed browser is called the Browser pane.